Ines keeps her lab's Linux settings in a shared folder that her whole team can edit, and she links files from there into `/etc`. She plans to handle Claude Desktop's Claude for Government settings the same way.

That approach breaks the rules for this file. Claude Desktop on Linux reads its managed settings, such as `bootstrapUrl` (the address of Claude for Government), from `/etc/claude-desktop/managed-settings.json`, and these conditions apply:

- The file must be a regular file, not a symlink.
- The file and its directory, `/etc/claude-desktop`, must be owned by root.
- Neither the file nor the directory may be group-writable or world-writable.

Ines should copy the file into place on each workstation as a real file, set root as the owner of the file and directory, and remove write permission for group and others.